`/skills/{skill-name}/` is the path where Agent Skill files are copied inside the code execution container when a Claude Messages API request specifies Skills. The `{skill-name}` part is the Skill's name. For an Anthropic pre-built Skill that's a value like `pptx`, giving `/skills/pptx/`. For a custom Skill it's the `name` declared in `SKILL.md`. The directory is never named after the `skill_01...` ID.